To turn a formative math check into a deck that a teacher can project, Claude is given two steps. It first creates the deck from the Slides type, titling it with the topic. It then writes and formats the deck according to the instructions that belong to the Slides type itself. These steps are set by `rendering/claude-artifact.md` in Anthropic's `k12-check-for-understanding` skill, and they apply when the skill's Step 5 found a Slides type.